**Zoom Cobrowse customer token request: what do I send, what comes back?**

Send a POST with `Content-Type: application/json` to your own token service. In the Zoom plugin's Cobrowse get-started guide, the customer page's body has three fields: `role: 1` (1 means customer), a `userId` and a `userName`. The example builds the ID as `'customer_' + Date.now()`. The JSON response contains `token`, the customer's JSON Web Token (JWT).

```javascript
const response = await fetch('https://YOUR_TOKEN_SERVICE_BASE_URL', {
  method: 'POST',
  headers: { 'Content-Type': 'application/json' },
  body: JSON.stringify({
    role: 1,
    userId: 'customer_' + Date.now(),
    userName: 'Customer'
  })
});
const { token } = await response.json();
```

Replace the placeholder URL with the base URL of your token service.